"Above your cost limit" is the label given to a paid latency lever that exceeds what a Claude API application is allowed to spend per task. The lever is not dropped from the findings: it stays listed, with its price, as an option the owner can still choose. When the owner never set a limit, the one applied is the default, no extra cost, and the label says that the limit is a default and not the owner's own.